Lower costs are the reason a Haiku model handles the requests in Anthropic's Python moderation functions `moderate_message` and `assess_risk_level`. The two build different prompts, one asking for a violation flag and the other for a risk level, yet they reach Claude through matching arguments: a `messages` list with one user entry and a `max_tokens` value of 200.

```python
response = client.messages.create(
    model="claude-haiku-4-5-20251001",  # Using the Haiku model for lower costs
    max_tokens=200,
    messages=[{"role": "user", "content": assessment_prompt}],
)
```

In this snippet `client` is an `anthropic.Anthropic()` instance, `assessment_prompt` is the moderation prompt, and the Python SDK method doing the work is `client.messages.create`.